`web_search_20250305` is the `type` value for basic web search on Claude Platform. It lacks dynamic filtering, the step in later versions where Claude runs code to trim results. Each search result therefore enters the context window, and much of that content can be irrelevant to the request. A Messages API tool entry for this version, in Python:

```python
tools=[{"type": "web_search_20250305", "name": "web_search"}]
```